**Surely the cleanest design is to move the authorization endpoint onto the tunnel hostname next to the token endpoint? This is for a tunneled MCP server in Claude Enterprise.**

That design breaks sign-in, because the two endpoints have different callers. The authorization endpoint is opened by the member's browser, and an MCP tunnel hostname such as `https://auth.abc123.tunnel.anthropic.com` takes connections from Claude alone, so a browser can't load it. Keep the authorization endpoint public, or on a corporate network that the member's device is on.

The token endpoint is called by Claude, as are the metadata and any dynamic client registration endpoint. Each of those has to be public or on a tunnel hostname.